**Q: I was reading the React + TypeScript + Vite template in Anthropic's re:Invent 2025 coding agent demo, and I came away thinking both of the React plugins it mentions run on Babel. Is that right?**

No, only one of them does. The README of `frontend-scaffold-template` in anthropics/riv2025-long-horizon-coding-agent-demo lists two official Vite plugins, and each uses a different tool for React Fast Refresh:

- `@vitejs/plugin-react` uses Babel for Fast Refresh.
- `@vitejs/plugin-react-swc` uses SWC for Fast Refresh.

The `-swc` suffix marks the SWC plugin. The README's wording is "Currently, two official plugins are available", and the repository is archived and no longer maintained, so the list will not be updated.